Marta, a postdoc in a discovery group, has just been given a login on her lab's GPU machine and wants Claude to help her design small proteins that stick to a chosen target. The tool for this is Binder Gauntlet, a skill in Anthropic's `anthropics/life-sciences` marketplace for Claude Code. It designs and checks de novo miniprotein binders, meaning small binding proteins designed from scratch.

Her setup matches Route A, which is Claude Code running on a GPU machine the user controls. Step 1 takes about 5 minutes. In Claude Code, on that machine, she runs:

```
/plugin marketplace add anthropics/life-sciences
/plugin install binder-gauntlet@life-sciences
/status
/model <program model id>
```

The first two commands add the marketplace and install the skill. With `/status` she confirms that the organisation shown is correct, and `/model` selects the model of the program under which her organisation is approved.